Two colleagues at a nonprofit want Claude to follow their grant-reporting routine without being reminded of it each time. Devon, a developer, wants to decide how each file is laid out. Priya writes the grant applications and has never edited a code file.

Both can create a Claude skill, a playbook that teaches Claude a workflow, and there are two paths to one. Devon can write the skill's files himself, which gives him full control over structure and implementation. Priya can create hers through conversation: she describes her process to Claude in natural language, and Claude takes care of the formatting and structure. The conversational path makes Skills accessible to anyone, regardless of technical background, so Priya's part is to explain how she works and share any materials she wants included.